**Where MCP filesystem proposals are discussed and reviewed**

Proposal review and technical discussion about filesystem semantics for Model Context Protocol (MCP) Resources have a 60-minute meeting set aside for them. The charter schedules that meeting biweekly, though only provisionally, because the first session is to set the cadence and may change it. This meeting of the MCP Filesystems Working Group is called the Working Session.